**Full example of a Claude Desktop SSH link, please. Host, custom port, folder, starter prompt.**

This link uses all four parameters:

```text
claude://code/new?ssh_host=build.example.com&ssh_port=2222&ssh_folder=/srv/payments&q=Investigate%20the%20failed%20deploy
```

It opens Claude Desktop's page for starting a new Claude Code session on an SSH host. The `ssh_host` value names the host `build.example.com`, `ssh_port` sets port 2222, and `ssh_folder` points to `/srv/payments` on the remote machine. The `q` value is URL-encoded, so each `%20` is a space and the prompt box shows "Investigate the failed deploy". Desktop asks the user to confirm before selecting the connection, and it fills in the prompt without sending it. Links like this require Claude Desktop v2.110.0 or later.